Enterprise Frontier Safeguards (EFS), in beta on Claude Platform on AWS, belongs in a new organization when a company has both a Business Associate Agreement (BAA) with Anthropic and Legacy Zero Data Retention (ZDR). Such a company should not confirm that its current organization is free of protected health information (PHI). The instruction covers both channels for confirming: the Verification Portal and the Anthropic account team.